Students using Henrik's programming tutor often finish one exchange and then stare at an empty input box. He has been hard-coding hints such as "try running the tests", which rarely match what just happened.

The TypeScript Agent SDK can deliver a predicted next user prompt. `SDKPromptSuggestionMessage` has `type: "prompt_suggestion"` and holds the prediction in its `suggestion` string. Two conditions apply: `promptSuggestions` must be enabled, and Claude Code must have generated a suggestion for that turn. The message is emitted after the turn. Some turns get none, so Henrik's interface must not wait for one, and it should leave the box without a hint when nothing arrives.

```typescript
type SDKPromptSuggestionMessage = {
  type: "prompt_suggestion";
  suggestion: string;
  uuid: UUID;
  session_id: string;
};
```

His handler checks `message.type === "prompt_suggestion"` and shows `message.suggestion` near the input box.